**Q: If I want an agent to improve from human feedback, what counts more: lots of quick ratings or a few careful comments?**

A: The Warp team, which builds self-improving agents on the Claude Platform, holds that quality matters more than volume, though volume helps. A small amount of detailed, domain-specific feedback from a senior engineer can be worth more than lots of cursory feedback, because a binary thumbs up/down doesn't say why. Warp founder Zach Lloyd says even a relatively small sample can give really good signal when it is very detailed and covers domain-specific knowledge that the agent "otherwise would have no way of getting." He doesn't dismiss quantity, adding, "the bigger the corpus of quality signal, the better."